**Q: How can I tell from C# when an uploaded Claude file will expire, or whether it expires at all?**

Read `ExpiresAt` on the file's `FileMetadata`, the object that `client.Files.Upload` returns in the Anthropic C# SDK. It holds the expiry time for a file uploaded with `ExpiresInSeconds`, and it is `null` for a file that has no expiry. With `temporary` as the upload result:

```csharp
Console.WriteLine($"{temporary.ID} {temporary.ExpiresAt}");
```

That behavior applies when you call the Files API through `client.Files` with no beta header, which needs SDK 12.41.0 or later. Requests that still send the older `files-api-2025-04-14` header behave differently: they receive the field only when an expiry has been set.